`blocked_domains` and its counterpart `allowed_domains` carry the same names in both Claude APIs that support web domain restrictions. The first lists hosts that `web_search` or `web_fetch` can never reach, and the second lists the only hosts the tool may reach. Placement is what changes between the APIs. A Messages API request sets them on the tool in the request. Managed Agents, where the feature is in Beta, sets them on the `web_search` and `web_fetch` entries of the agent toolset.